"What do I actually type to get started?" asks Hana, a freelance mobile developer who has heard that her coding tool can pick up work on a client's codebase before she begins her day. She has no wish to guess at the first step.

The command she needs in Claude Code is this one:

```
/schedule
```

It creates a routine. According to the description of the Code with Claude session on building a proactive agent workflow with Claude Code, routines turn Claude Code into a proactive teammate that reads the repository and opens a pull request before the developer's laptop is open. That description promised attendees they would "leave one /schedule command away from your first." It also said they would see one routine built end to end and learn the trigger, context and steering decisions behind any routine, so Hana can watch the recording before she runs `/schedule`.